**Q: I'm starting on an iPhone app with Zoom meetings in it. Which environment variables does the Zoom plugin for Claude say I should plan for?**

The partner-built Zoom plugin in Anthropic's GitHub repository anthropics/knowledge-work-plugins includes an environment-variables reference for the Zoom iOS Meeting SDK, and it lists six:

- `ZOOM_SDK_KEY`: SDK signing identity (required)
- `ZOOM_SDK_SECRET`: server-side signing secret (required)
- `ZOOM_MEETING_NUMBER`: meeting identifier (needed to join or start)
- `ZOOM_MEETING_PASSWORD`: meeting passcode (conditional)
- `ZOOM_ROLE`: signature role, `0` for attendee and `1` for host (required)
- `ZOOM_ZAK`: host authorization token (needed for a host start)

Three of the six are always required, and the other three depend on what the app is doing with the meeting.